**Do I have to reconnect to get the live feed back?**

*After paging up to reread an earlier tool call, my ant terminal no longer jumps to new activity. My fix so far is quitting and running the command again, which feels wrong.*

Reconnecting isn't needed; press End. The terminal view of `ant beta:sessions connect` (`ant` CLI 1.32.0 or later) pauses following as soon as you scroll up through the transcript of a Claude Managed Agents session, and End resumes it. The pause is the view's normal behavior, not a dropped connection. Page Up and Page Down are the keys for moving through the transcript, so a typical sequence is Page Up to find the earlier call, then End to rejoin the live output.